Seven routes to Claude offer schema-matching JSON at the same status level. One is the Claude API and another is Microsoft Foundry. Three involve Amazon: Claude Platform on AWS, Amazon Bedrock and Amazon Bedrock (bedrock-runtime). The remaining two are Claude Models on Google Cloud (Google managed) and Claude Models on Google Cloud (Anthropic managed). On each, the status is stable, matching the overall status of the feature, which is named structured outputs and holds Claude's response to a JSON schema included in the request.